Bulk document intake, Step 2 of the `onboarding` skill in Claude for Manufacturing, is both skippable and re-runnable. If the user answers "I don't have any of that", the step ends and every later setup question is asked directly. If the user comes back later with "Here's more", the step runs again, and it covers only the new files.